Moving traffic, removing a mark and deleting a user profile are the actions available when one of your Claude customers should stop receiving this coverage through you. The user profile is the API record whose ID travels with the customer's requests, and the mark is the eligibility flag that you set on it. Together these actions make up offboarding, or ending Enterprise Frontier Safeguards (EFS) for a customer. Offering EFS to your customers is in beta.